A systems engineer at an architecture practice is ready to connect the firm's software to its staff training records, but he has no credential to use and doesn't know whom to ask. The records are Claude Academy enrollments, which eligible Claude Enterprise organizations can read through Anthropic's Admin API.

The person he needs is the organization's primary owner. To start, the primary owner creates an Admin API key with `read:academy`, a new permission for reading these records. The engineer's request should therefore name both things: an Admin API key, and the `read:academy` permission on it. With that key, the firm's software can call the read-only endpoint `GET /v1/organizations/academy/enrollments` and read current members' enrollments, status, and completion dates for courses that count toward the organization.